A legal ops manager suspects that what teams do with AI has slowly moved away from what the written policy says. On top of that, marketing has just proposed a new way of working and wants to know if the policy covers it.

Both questions go to one command in Anthropic's `ai-governance-legal` plugin, from the claude-for-legal repository:

```
/ai-governance-legal:policy-monitor
```

It runs a weekly sweep for AI policy drift, the gap that opens between policy and practice, or it answers a direct query about a proposed new practice. The skill crawls outputs for practice drift and drafts updates to the AI policy language. The sweep needs an outputs folder configured during setup, while direct-query mode works without one. The manager can ask about marketing's proposal directly, and a lawyer reviews any drafted policy language.